An industry scientist is impatient: his idea seems sound, it is all in his head, and being sent back to revise an early planning step feels like failure. Skill 9, the Meta-Framework of the scientific-problem-selection skill in Anthropic's bio-research plugin, states ten key principles, each preferring one approach to another:

1. Systematic over ad hoc, so nothing is forgotten.
2. Iterative over linear: expect to loop back.
3. Documented over mental: writing forces clarity.
4. Integrated over fragmented: all skills connect.
5. Living over static: update as you learn.
6. Thoughtful over fast: time invested now saves years later.
7. Honest over optimistic: rigor protects against wishful thinking.
8. Prepared over surprised: anticipate adversity.
9. Flexible over rigid: parameters float when needed.
10. Passionate over obligatory: alignment matters.

Principles 2, 3 and 6 address his complaints directly.